Luis manages procurement and has never written code. He wants his vendor-comparison routine packaged for reuse and assumes that means assembling files by hand.

Claude builds the package for him as a plugin, a group of files that teaches Claude a specific job. On any paid plan (Pro, Max, Ultra, Team, Enterprise), the steps are these:

1. Select **Customize > Plugins > Add > Create with Claude**. This starts a conversation with a request already filled in.
2. Describe the plugin to build, in this case the vendor-comparison routine.
3. Wait for Claude to finish, at which point it shows the plugin as a file card.
4. Select **Save plugin** to add it to the account.

A plugin added in Claude on the web or in Claude Desktop is saved to Luis's account, so it follows him to Claude Code as well.